**Hi all! My Claude Sonnet 5 reports get cut off mid-sentence. I call it with Converse on Amazon Bedrock (bedrock-runtime). Can I get it to carry on from the cutoff with a resumption token?**

Not through Converse. The feature you're describing is Resumable Messages, a beta in which a long response pauses, returns a resumption token and continues in a later request. Amazon Bedrock (bedrock-runtime) supports it through InvokeModel only. Claude Sonnet 5 is on the bedrock-runtime list of supported models, so the model is fine, and the calls that need to resume have to move from Converse to InvokeModel. The beta also isn't available on bedrock-runtime in AWS GovCloud, whichever operation you use.